Wedding venues arrange tables in a desktop floor-plan editor, and a developer wants `claude-opus-5-6` to adjust the layouts. His capture function produces a PNG. He is unsure what to hand back and what the numbers in a later click will refer to.

In the Claude Python SDK's beta computer toolset, a subclass of `BetaAbstractComputerToolset20260801` returns typed results imported from `anthropic.tools.computer`. The `screenshot` tool returns a `BetaScreenshotResult` holding base64 PNG data, and `cursor_position` returns a `BetaComputerCursorPositionResult`.

```python
def screenshot(self, context, input) -> BetaScreenshotResult:
    data = self.display.png_base64()
    return BetaScreenshotResult(data=data, media_type="image/png")

def cursor_position(self, context, input) -> BetaComputerCursorPositionResult:
    x, y = self.display.cursor()
    return BetaComputerCursorPositionResult(x=x, y=y)
```

`self.display` is his own wrapper around the desktop. The coordinates in the model's tool calls are pixel positions in the image that `screenshot` returned.